**What does "coexistence" mean on an Agent Skill evaluation?**

Coexistence is the check for collateral damage: does adding this Agent Skill degrade the other Skills? The subject of the measurement is partly the Skills you already have. A typical failure starts with the new Skill's description. When it is written too broadly, the new Skill steals triggers from existing Skills, meaning that it activates on queries that another Skill used to handle. As an illustration, a new Skill described as handling "anything related to customers" could take requests that belong to an existing `updating-crm-records` Skill. Coexistence is one of five dimensions that enterprises should gate on before deployment, and narrowing descriptions is one remedy when it fails.